A company's inventory lookup might be exposed through an MCP server that runs inside the company's private network. Connecting to such a server from the Claude Platform became possible on May 19, 2026. Anyone planning around the capability should note that it was offered as a research preview when it appeared. The feature to ask for is MCP tunnels, whose stated purpose is connecting to MCP servers in your private network.